**Q: My understanding is that if the ip-legal infringement triage comes out strongly in our favor, Claude goes ahead and drafts the demand letter in the same run. Correct?**

No. The infringement-triage skill in Anthropic's claude-for-legal ip-legal plugin tells Claude not to draft the letter automatically from the triage. Its stated reason: "The decision to assert is the approver's, not the triage's."

Drafting the cease-and-desist, the takedown or the complaint is on the skill's list of things it does not do. Two separate skills, `/ip-legal:cease-desist` and `/ip-legal:takedown`, handle the letter and the takedown, and both are gated by the approval chain in the practice profile, the plugin's record of your enforcement posture and approval matrix. At most, the triage offers to hand off to them.